**Reliably detecting that the fallback model answered**

*Using the beta `fallbacks` parameter with `claude-fable-5-2`. I count `fallback` content blocks to track when the backup model served a turn. That catches everything, right?*

It misses some turns. In Claude API server-side refusal fallbacks (a declined request is re-run on another model), `fallback` blocks mark models that ran and declined in that turn. Sticky turns, which come from sticky routing, carry no such block even though the fallback model serves them. Look in `usage.iterations` for an entry of type `fallback_message` instead. The fallback model can refuse too, so also confirm that `stop_reason` isn't `"refusal"`, then read the serving model from `response.model`. In TypeScript, on the response from `client.beta.messages.create`:

```typescript
const fallbackRan = (response.usage.iterations ?? []).some(
  (entry) => entry.type === "fallback_message",
);
if (fallbackRan && response.stop_reason !== "refusal") {
  console.log(`Served by ${response.model}`);
}
```